**The prefix check on thinking blocks and MCP tools**

The prefix check on thinking blocks is a Messages API check that a changed tool list can trip. With the MCP connector (beta), tools come from remote Model Context Protocol (MCP) servers, and a server whose list isn't pinned may offer different tools from one request to the next. After such a change, the next request in the conversation can fail the check and receive a 400 error. Pinning the list, available with the `mcp-client-2026-09-15` or `mcp-client-2026-11-21` beta header, keeps server-side changes from altering what Claude receives.